# Troubleshooting `claude plugin update` and `claude plugin list` in Claude Code

**`Plugin "<name>" is not installed at scope user`**

This failure came from `claude plugin update` before Claude Code v2.1.281, when omitting `--scope` meant `user` and the plugin was installed only at project or local scope. On such a version, add `--scope project` or `--scope local`. From v2.1.281, the command picks the most specific scope holding the plugin for the current project, in the order local, project, user, managed.

**`--data-size names a plugin that is not installed`**

The name given to `--data-size` has no install record, so `claude plugin list` exits `1` and prints no list. Give the plugin as `name@marketplace`, or leave out the name to measure every installed plugin's saved data directory. The flag needs `--json`:

```bash
claude plugin list --json --data-size formatter@my-marketplace
```

For marketplace installs, `dataDirSize` reports `bytes` and `human`, and is absent when the directory is missing or empty. A value of `dataDirUnreadable: true` means the directory exists but couldn't be measured.

**A plugin isn't loading**

Run `claude plugin list --json` and read `errors`, which holds load errors. Each entry has a matching object in `errorDetails` with a diagnostic `type` and the names involved, such as the plugin, marketplace, server, or file. From v2.1.349, some of those objects carry a `cause`, such as `not-enabled` or `not-cached`. Warnings that aren't load errors go in `notes`, detailed by `noteDetails`.

**`hasUserConfig` is missing although the manifest declares options**

The field requires v2.1.285 or later and is `true` only when the plugin loaded and its manifest declares `userConfig` options. A plugin that failed to load has no such field, whatever its manifest says, so check `errors` first.